Three Fable models (Claude Fable 5.2, 5.1 and 5), two Mythos models (Claude Mythos 5.2 and 5.1), two Opus models (Claude Opus 5.6 and 5.5) and two Sonnet models (Claude Sonnet 5.6 and 5.5) can show status notes between tool calls. All nine have this beta Messages API feature, progress updates, on Amazon Bedrock (bedrock-runtime), Microsoft Foundry (hosted on Anthropic), Claude Models on Google Cloud (Google managed), Claude Models on Google Cloud (Anthropic managed) and the Claude API. Other platforms list fewer models.